**Q: Entra returns `AADSTS9010010` when users sign in to a managed MCP server. Should I turn on Omit resource parameter for all our servers to be safe?**

No. Set it to **On** only for a server whose identity provider rejects the OAuth `resource` parameter that Claude Desktop sends at sign-in, as with that Microsoft Entra error. The setting appears under **Bring your own client**; in an MDM or bootstrap configuration, set `oauth.omitResource` to `true`. Claude Desktop then sends no `resource` parameter for that server.

There is a risk. The token's API is then named only through **Scope**, and Claude Desktop doesn't check that the scope belongs to this server. If you enter another API's scope, the identity provider can issue a token for that API, and Claude Desktop sends it to this server.